**Q: Our team standardized on the 1-hour prompt cache for every Claude Fable workload because it seemed like the safe, cheap default. Was that the right call?**

It depends on how long your pauses last. Anthropic compared the 1-hour cache with a 5-minute cache kept warm by keep-alive requests, which resend the unchanged prefix with `max_tokens: 0`. On a 20-issue triage job, keep-alive cost less than the 1-hour cache on both Claude Fable 5.1 and Claude Fable 5.2 in three schedules: no pauses, 10% of turns paused, and every turn paused 6 minutes. The ranking reversed with 45-minute pauses, tested on a 5-issue subset, where the 1-hour cache was cheaper on both models. Your default matches those results for long waits but not for short ones.